**My Go client uses an API key, but one call has to go out with an auth token. Do I need a second client?**

One client is enough. In the Anthropic Go SDK v2 (API version `2026-10-21`), a credential option placed on a request replaces the client's credential for that request only:

```go
client := anthropic.NewClient(option.WithAPIKey(apiKey))

client.Messages.New(ctx, params, option.WithAuthToken(token))
```

Older code often paired `option.WithAuthToken` with `option.WithHeaderDel("X-Api-Key")` to keep the key off the call. Delete that line rather than rewriting it to remove `Authorization`, which would strip the token. The other credential options (`option.WithAPIKey`, `option.WithConfig`, `option.WithProfile` and `option.WithFederationTokenProvider`) replace the client's credential on a request in the same way.